**Q: One connection in the theory-of-change chain Claude drew really nags at me. How do I dig into just that one?**

Click that arrow in the diagram, or ask Claude in chat to focus on the link. Claude expands on three things: the assumption the link depends on, what typically breaks it, and the early signal that would tell you whether it is holding. For a youth mentoring program, the request might read:

"Focus on the link between contact hours and stronger school connection. What would have to be true for that to hold, and what would the early warning signs be if it isn't?"

Name the two boxes on either side of your arrow in the same way.